# Effort, model tier and cost per task

Two settings on the Claude API change what a model costs to run on a task. Lowering `effort` reduces the thinking and tool-use tokens the model spends while the same model keeps running. Changing the model string alters both the per-token price and the intelligence ceiling. Because per-token price is not per-task cost, the way to compare them is to measure.

The measurement is called a model-and-effort ladder. Each combination runs against the same eval, descending from Opus at high, medium and low effort through Sonnet at those three levels and ending at Haiku. Three numbers are kept for each rung: the pass rate, the number of requests and the cost per task. The goal is the least expensive rung that still clears the quality bar.

A ten-claim insurance adjudication eval in the Claude Cookbook guide "Cost Optimization on the Claude API" (August 9, 2026) shows the size of each lever. Within Opus, effort alone moved cost per task from about $0.15 (high) to about $0.137 (medium) and about $0.12 (low), a saving of roughly a fifth from top to bottom, and every run stayed at 10/10. Requests edged down as well, from 34 and 35 at high effort to 33 at low.

Changing the tier saved more. Sonnet at medium effort cost about $0.05 per task and was the cheapest rung to hold 10/10 in both trials. At a volume of 10,000 tasks it came to about $500, roughly a third of the $1,500 or so that the Opus high-effort baseline cost. Both results are specific to that eval and to the Opus and Sonnet models the guide used.